Priya runs IT for a logistics company on a Claude Enterprise plan. Several teams have Claude doing work on a schedule, and she wants to know whether the company's rules for deleting old data reach those automatic jobs.

For most of them, the answer is yes. On December 8, 2026, Anthropic announced in its Claude changelog that custom data retention periods on Enterprise plans now cover most Claude Cowork scheduled task runs. A retention period is the length of time data is kept before deletion. The announcement says "most" runs, so Priya should not assume that every scheduled run is included. For details on what gets deleted, Anthropic points readers to the Help Center.